Sections 8-11 of a draft trial protocol, and the results of its sample size calculation, each get their own file when Anthropic's clinical-trial-protocol skill (healthcare plugin, anthropics/healthcare on GitHub) runs its fourth step. The protocol text is written to `waypoints/04_protocol_operations.md`, while the calculation output lands in `waypoints/02_sample_size_calculation.json`. Progress is also recorded in files that already exist: `waypoints/02_protocol_metadata.json` gains `waypoint_files` and a completed mark for step 4, and `waypoints/intervention_metadata.json` is updated too. All of this is the work of Step 4, Clinical Protocol Operations and Statistics.